An exam-question generator overrides only effort on its backup model and finds the rest of its output settings gone. Its requests send the `server-side-fallback-2026-06-01` header.

Under that older Claude API beta, an entry's `output_config` replaces the whole object. Under `server-side-fallback-2026-07-01`, it combines field by field, so switching headers fixes this. The older beta differs in other ways too:

- It accepts lists, but `"default"` returns a 400 error.
- Unsupported `thinking`, effort, or task budget returns a 400 error; set the whole field on the entry.
- `null` on an entry counts as not set.

Both betas run at standard speed when the request's `speed: "fast"` is unsupported, and both are fallback credit betas, so refusals include the token fields. With any other `server-side-fallback` beta, `fallbacks` returns a 400 error.